To keep working with Claude at pay-as-you-go rates after a Pro, Max, or Ultra plan's limits run out, a subscriber switches on one toggle, adds a payment method if the account doesn't have one yet, and then chooses spending preferences. The toggle sits in the Usage credits section of the Claude account's Settings > Usage page.